The endpoint reference on a logistics company's GitBook site isn't showing what an API engineer expects. The page contains a block like this one:

```
{% openapi %}
```

She needs help working out what is wrong, and later she wants to reorganize the reference as a whole.

The GitBook plugin in the Claude Marketplace includes write-openapi, a skill for OpenAPI/Swagger API reference documentation in GitBook. Its listing gives four jobs: author, configure, structure and troubleshoot. Her immediate problem falls under troubleshooting, and the reorganization falls under structuring.

The listing also says when the skill applies: whenever a task involves a GitBook OpenAPI block or `{% openapi %}` block. Since her page uses exactly that block, write-openapi is the skill in the plugin that matches her task.